**Information Claude requests when debugging a Zoom integration**

To debug a failing Zoom integration, Claude is directed to ask the user for five things. It wants the error text exactly as it appeared, the platform along with the SDK or runtime in use, and a sample of the relevant request or payload. It also asks what worked as against what failed, and whether the problem is reproducible or intermittent. The instruction comes from the partner-built Zoom plugin in the anthropics/knowledge-work-plugins GitHub repository, in its debug-zoom-integration skill.